On a shaky connection, Jamal's hotel concierge bot retries every failed request by sending the guest's question again. Some conversations now contain the same question twice.

He uses message threads (beta) in the Anthropic TypeScript SDK, and a thread may keep a message even when `send()` or `stream()` fails. The length of `thread.messages` tells him which case he has. If it is longer than before the call, the thread kept the message, and the retry is `send()` with no messages, since sending the message again would repeat it. If it did not grow, he makes the same call again.

```ts
const question = { role: 'user', content: 'Is late checkout possible?' } as const;
const before = thread.messages.length;
try {
  await thread.send(question);
} catch {
  if (thread.messages.length > before) await thread.send();
  else await thread.send(question);
}
```